**Is `session.status_idled` a typo? I've only ever seen `session.status_idle`.**

Both names are real, and they belong to different channels. In Claude Managed Agents (beta), some session webhook events are spelled differently from the matching events on the session's SSE event stream:

| Event stream | Webhook |
| --- | --- |
| `session.status_idle` | `session.status_idled` |
| `session.status_running` | `session.status_run_started` |

The `session.status_idled` webhook tells you the agent is awaiting input, for instance a tool permission approval or a new user message. The `session.status_run_started` webhook tells you the agent started running, and it fires each time the session's status transitions to `running`, so one session can produce it more than once. Subscribe and match on the webhook spellings in webhook code.